**A plugin row falls after Chat and Cowork unified is enabled**

Suppose an organization turns on Chat and Cowork unified, which puts Cowork's features inside claude.ai chat, and members shift their work to chat or to cloud sessions. They may use skills as much as before, yet one figure in the Claude API's Get Plugin Usage results (`GET /v1/organizations/analytics/plugins`) can decline. Skill use in chat and cloud sessions is almost never counted in that row. The row in question is the one whose `plugin_name` is `anthropic-skills`.